A platform administrator at a publishing firm, Dana, is setting up a spare Linux box to check each new runner image before it reaches production. She wants a checklist for that box.

Claude Code's example end-to-end test script fits the job. It tests a self-hosted environment (public beta, Team and Enterprise plans) and runs on the same machine as the test runner. That machine needs:

* A git checkout of the repository the session should work in, from which the script is run.
* A runner started on this host with `E2E_REPLY_DIR` exported and the capture Stop hook installed. The hook writes each turn's final reply into that directory.
* A claude.ai account sign-in through `claude auth login`. API keys aren't accepted for the dispatch calls.
* `jq`.
* Claude Code v2.1.224 or later.

Dana installs the hook before starting the runner, which snapshots `~/.claude/` once at startup, and only on test runners.